The context window of Claude Haiku 4.5 (`claude-haiku-4-5`), meaning the maximum number of input tokens it accepts, is 200K. A prompt above that size does not fit. All 17 remaining current models on the Claude API offer 1M tokens, which is five times as much, although the three Claude Mythos models among them are limited to verified organizations. The Models API reports the live value in `max_input_tokens`, shown here with the Python SDK:

```python
m = client.models.retrieve("claude-haiku-4-5")
m.max_input_tokens   # context window (int)
```